**Q: How do I check that my clone of anthropics/commerce-agents is healthy, and what does its CI run?**

Three commands verify the repository:

```bash
ruff check . && ruff format --check . && pytest && python scripts/check.py
python scripts/verify_all.py
python scripts/smoke_chat.py --vertical travel
```

The first line is the base check. `verify_all.py` runs that line plus deploy dry runs and web builds. `smoke_chat.py` holds one live conversation, so it needs an API key.

CI installs from `requirements-dev.txt`, which adds pytest and ruff, on two Python versions. It also builds the eight web apps and checks that the package names stay unregistered on the public index, since the pin files install the packages from their directories and never from the index.